Marco's internal assistant at a logistics startup has grown to dozens of narrow functions, each written for one exact request. Whenever a colleague asks for something slightly different, none of them fits and he writes another.

The remedy is a change in how he designs tools for his Claude agent, the setup in which Claude receives a goal and tools and plans how to use them. The key insight for building effective agents is to provide reasonably abstract tools rather than hyper-specialized ones. Marco should focus on tools that Claude can combine creatively instead of tools that solve one specific problem.

Claude Code follows this principle. It has generic tools such as `bash` to run commands, `grep` to search file contents and `edit` to edit a file, and it has no dedicated "Refactor" or "Run Tests" tool. It accomplishes those tasks by combining the basic ones.